Disconnecting Remote Control and then retrying is the remedy for one specific error in Claude Code's VS Code extension. The situation is that Remote Control has connected, and afterwards the extension reports that a usage fix didn't go through completely. The exact wording of that error is `The usage fix wasn’t fully sent. Open usage and try again.`